One non-deferred tool, meaning an entry in `tools` without `defer_loading: true`, should be present from the first request of any Claude API conversation that may ever use tools. Deferring every tool can get a 400. The rule matters for applications built around preserved thinking on models such as Claude Fable 5.2, where the initial tool set is declared at the start and a regular tool is never appended later.